Managing workload identity federation (WIF) objects for an organization takes 13 endpoints in the Claude API. Five handle federation issuers and five handle federation rules, and in each case they cover creating, listing, getting, updating and archiving. The remaining three add a workspace to a rule, list a rule's workspaces and remove a workspace from a rule. Together these three groups make up the Federation section of the Claude API's beta organization reference.